A freelance cloud consultant works for both a furniture retailer and its sister brand, each with a separate Anthropic organization, and her laptop holds credentials for the two. She is about to point the retailer's product-description workspace at a new Amazon S3 bucket, figuring that a mix-up could be undone later.

She should assume it can't. With customer-owned storage in the Enterprise Frontier Safeguards (EFS) beta, which keeps a workspace's Sealed Safety Data in your own bucket, selecting a bucket for a workspace in the Claude Console ties it to that Anthropic organization. In the Admin API, the first attach request that succeeds ties the bucket, its name, its KMS key, and its IAM roles to the organization. Treat either tie as permanent. Before selecting, she checks which organization she's signed in to. Before sending a request, she checks which organization the key or token belongs to.